**I have single-cell runs from several batches and need to merge them, then label the cell types. Which methods does Claude's scVI-Tools skill handle for that?**

Both steps are covered by the scVI-Tools skill bundle, a single skill for Claude built around scvi-tools. For batch integration, meaning combining your separate batches into one analysis, it covers scVI and scArches. For cell type annotation, the labeling step, it covers SCANVI and CellAssign. So the pairing to remember is scVI or scArches for merging the batches, and SCANVI or CellAssign for assigning cell types. Each of those models comes with a step-by-step workflow, parameter tuning guidance and troubleshooting help in the skill.